Hierarchical multi-agent systems, in which a supervisor agent delegates to specialist agents, have economics in their favor despite higher token usage, Anthropic argues in its guide "Building Effective AI Agents". The guide acknowledges that multi-agent systems consume significantly more tokens than single interactions. It holds that the performance gains justify that cost for high-value, complex tasks that require specialized knowledge or exceed single-agent context limits.